**Where a structured-output schema goes in the Python Claude Agent SDK**

After defining a schema, such as a dataclass describing the JSON an agent should return, a developer must hand it to the agent so that responses are validated against it. The Python Claude Agent SDK accepts it through `ClaudeAgentOptions`. Which parameter carries it can differ between SDK versions, so the name should be confirmed in the Python SDK reference for that class. The `output_schema` key that appears in Anthropic's agent-sdk-workshop is a conceptual illustration and shouldn't be assumed to be the actual parameter.